**Is a `.plugin` file some special container?**

*A colleague handed me `onboarding-kit.plugin` to publish. Should I convert it to something first? Everything inside sits in a folder called `onboarding-kit/`.*

No conversion is needed. The Claude Enterprise Plugins API treats a ZIP file as an archive when its name ends in `.zip` or `.plugin`, so your file qualifies as long as it really is a ZIP. The enclosing folder is fine too, since an archive may wrap all of its contents in one top-level folder.

An archive is one of two accepted forms. The other is a set of individual files. The same choice applies whether you create a plugin (`POST /v1/organizations/plugins`) or add a version to an existing one (`POST /v1/organizations/plugins/{plugin_id}/versions`).